**Q: Stages of the Claude Cookbook's LlamaIndex RAG example, in order?**

There are six in the Python notebook "RAG pipeline with LlamaIndex" (published March 1, 2024), which builds a basic retrieval-augmented generation (RAG) pipeline with Claude:

1. Set up the LLM and the embedding model (Claude Opus 5.5 and `BAAI/bge-base-en-v1.5`).
2. Download the data, a Paul Graham essay.
3. Load the data with `SimpleDirectoryReader`.
4. Index the data with `VectorStoreIndex`.
5. Create a query engine from the index.
6. Query the engine with a question.

Before the first stage, the notebook installs three LlamaIndex packages and puts the Claude API key in the `ANTHROPIC_API_KEY` environment variable.